Omar keeps the inventory of software integrations at an advisory firm that is an existing 55ip client. The advisors want to work on tax-aware portfolio changes from Claude, and his form asks for the exact name of every tool the integration provides.

The J.P. Morgan Asset Management (55ip) connector for Claude lists four tools in the Claude marketplace:

- `generate_proposal`
- `generate_proposal_pdf`
- `get_proposal_results`
- `get_proposal_status`

Every name contains the word "proposal." The connector lets advisors generate personalized Tax Transition Proposals, which illustrate scenarios for moving a client's existing holdings into a new investment strategy, and the workflow allows a PDF to be created from the results. The listing also states that the 55ip MCP generates proposals only and does not create transactions.

Omar enters the four names on his form and notes that the capability is for existing 55ip clients only.